**Q: A teammate says compaction and context editing only exist on Anthropic's own API, so our Vertex AI agent can't use them. True?**

Your teammate is mistaken. Compaction and context editing for Claude are each offered on Google Cloud Vertex AI, as well as on the first-party Claude API, Claude Platform on AWS, Amazon Bedrock and Microsoft Foundry. On all five they are in beta, and neither is generally available even on the first-party API.

One gap matters if you also deploy to Bedrock. Claude Fable 5.2 and Claude Mythos 5.2 aren't listed there for on-demand, background or keep-tail compaction, or for the tool runner compaction helper, so don't count on those with either model on Bedrock.